**Q: Who in our Claude Enterprise organization do I ask to retire an old CA on our MCP tunnel, and what should I tell them to click?**

Ask someone with the Owner or Primary Owner role. They go to **Organization settings > Tunnels** in claude.ai (https://claude.ai/admin-settings/tunnels) and open the tunnel's page. Each certificate authority (CA) there has a three-dot menu containing **Revoke**, and each connect token has the same menu with the same action.

Timing matters when you send the request. A tunnel can hold several connect tokens and CAs at once, so get the replacement deployed first and have the Owner revoke the old CA after that.